Finishing a half-created workspace normally means updating it, using the ID that `error.details.workspace_id` supplies, since that is what the response's message usually directs. The route differs for an organization with Legacy Zero Data Retention (ZDR). Told to update, such an organization should archive that workspace and then create a replacement. Both paths begin with the same response to a Claude Platform Admin API create request in Enterprise Frontier Safeguards (beta): `workspace_created_incomplete`. Read its message first, and don't simply repeat the create.